**So I'm paging through our plugins and two entries have exactly the same name. Also one I noted last month seems to be called something else now. Is the list broken?**

Both observations are expected in the Claude Enterprise Plugins API. A plugin's `name` has to be unique only inside its own marketplace, so two marketplaces in one organization can each hold a plugin with the same name. Their `marketplace_id` values will differ.

The rename points to a member-owned plugin. When a member renames their own plugin in claude.ai, its `name` changes. For an organization-owned plugin, `name` is fixed. To follow one plugin from month to month, record its `id` (prefixed `plugin_`) rather than its name.